The Voiceflow plugin is a listing in the Claude plugin marketplace on claude.com, at claude.com/marketplace/plugins/voiceflow. It lets a user connect Claude to Voiceflow and then build and improve agents with shared product guidance. The listing's own summary reads: "Connect to Voiceflow, then build and improve agents with shared product guidance." The page carries an "Add to Claude" button, and it shows the connectors and skills that come with the plugin under the heading "What's included".